The `deletion_protection` argument on the Terraform resource `anthropic_beta_claude_tag_slack_channel` is on by default, and a channel that you import gets the same default. It makes plans that would destroy the Claude Tag channel resource fail. It does not block a `removed` block or `terraform state rm`, the two ways to stop managing a channel while keeping it. The Claude Tag API is in beta and available only to Claude Enterprise organizations.